**Comparison: TypeScript SDK and fastmcp registration for MCP resources and prompts**

The `build-mcp-server` skill of the `mcp-server-dev` plugin (anthropics/claude-plugins-official) includes a reference, `resources-and-prompts.md`, that shows each Model Context Protocol (MCP) registration twice: once for the TypeScript SDK and once for fastmcp in Python. A resource is data read at a URI, a resource template is one registration that serves many URIs, and a prompt is a parameterized message template that the user picks. TypeScript uses method calls on `server`, while fastmcp uses decorators on `mcp`.

| Feature | TypeScript SDK | fastmcp |
|---|---|---|
| Static resource | `server.registerResource` with a name, URI, metadata and handler | `@mcp.resource("config://app/settings")` |
| Resource template | `new ResourceTemplate("file:///{path}", { list: undefined })` replaces the fixed URI | `@mcp.resource("file:///{path}")` |
| Prompt | `server.registerPrompt` with a name, `{ title, description, argsSchema }` and a handler | `@mcp.prompt` |

**Inputs.** A static TypeScript handler is async and receives `uri`. A template handler also gets the template variables as a second argument, written `async (uri, { path }) => ...`, and the `ResourceTemplate` class is imported from `@modelcontextprotocol/sdk/server/mcp.js`. In fastmcp the variable turns into an ordinary parameter, `path: str`. TypeScript prompts declare their arguments in `argsSchema` with fields such as `z.string()` or `z.string().optional()`.

**Metadata.** The static TypeScript resource example supplies `name`, `description` and `mimeType` in its metadata object.

**Outputs.** TypeScript handlers return structured objects. The static resource handler returns `{ contents: [{ uri: uri.href, mimeType, text }] }`, and the prompt handler returns `{ messages: [{ role: "user", content: { type: "text", text } }] }`. The fastmcp functions in the reference return plain strings for both resources and prompts.